**Signing secret required: meaning and fix**

"Signing secret required" is a **Test connection** result in Claude Enterprise Inference hooks. It indicates that the organization has no signing secret, the value an AI security server uses to verify request signatures, so the test would go out unsigned. To resolve it, find **Request signing**, click **Generate secret**, and run the test once more.